**The filters object of upsertRule**

`filters` is the part of the Tres Finance upsertRule input that holds an ERP rule's conditions, as documented in the tres-erp-rule-suggestions skill of the TRES Finance plugin. It has fourteen array fields plus `isInternalTransfer`, `fromDate` and `toDate`. Each `assetClassNames` entry has `id`, `name`, `symbol`, `isVerified` and `assetClassId`.

```json
"filters": {
  "assetClassNames": [{"id": "Ethereum#verified", "name": "Ethereum", "symbol": "ETH", "isVerified": true, "assetClassId": null}],
  "wallets": [],
  "senders": [],
  "recipients": [],
  "platforms": [],
  "tags": [],
  "actions": [],
  "contracts": [],
  "specificIds": [],
  "walletTagsSenders": [],
  "walletTagsRecipients": [],
  "financialActionGroups": [],
  "contactGroupsSenders": [],
  "contactGroupsRecipients": [],
  "isInternalTransfer": null,
  "fromDate": null,
  "toDate": null
}
```